`onUserJoin` is the delegate callback that the partner-built Zoom plugin's Video SDK Linux bot example uses to subscribe to new participants' video. It receives an `IVideoSDKVector<IZoomVideoSDKUser*>`, walks it with `GetCount()` and `GetItem(i)`, and subscribes each user's video pipe at 720P, sending frames to `videoDelegate`.

```cpp
void onUserJoin(IZoomVideoSDKUserHelper*, IVideoSDKVector<IZoomVideoSDKUser*>* users) override {
    for (int i = 0; i < users->GetCount(); i++) {
        IZoomVideoSDKUser* user = users->GetItem(i);
        IZoomVideoSDKRawDataPipe* pipe = user->GetVideoPipe();
        pipe->subscribe(ZoomVideoSDKResolution_720P, videoDelegate);
    }
}
```